Volume, quality, efficiency and revenue opportunity are all tracked when a campaign's goal is generating leads. New contacts are counted as total leads, and those meeting a quality threshold as marketing qualified leads (MQLs). Spending efficiency is read from cost per lead (CPL), lead quality from the lead-to-MQL conversion rate, and revenue opportunity created from pipeline influenced. The campaign-plan skill in the marketing plugin of Anthropic's anthropics/knowledge-work-plugins repository gives these as its lead generation metrics.